MCP servers that run on the user's device, including managed MCP servers, supply tools that need Claude Desktop to be connected in an SSH remote session. The Claude Code engine runs on the SSH host, and while Claude Desktop is disconnected, a call to one of these tools fails after about 30 seconds. A task that depends on them needs the device kept awake and connected.